**The Zoom Apps deeplink endpoint**

`POST https://api.zoom.us/v2/zoomapp/deeplink` returns a URL that opens a Zoom App in the Zoom client. The Zoom plugin's Zoom Apps SDK OAuth reference calls it after web-based OAuth, with the body `{ action: '' }` and the access token in a Bearer header.

```javascript
const response = await axios.post('https://api.zoom.us/v2/zoomapp/deeplink',
  { action: '' },
  { headers: { 'Authorization': `Bearer ${accessToken}` } }
);

const { deeplink } = response.data;
```

The app then redirects the user to the returned `deeplink` URL.